# Two failures around the deadline, compared

The gotchas file of the grant-rfp-writer skill, part of Anthropic's small-business plugin, describes one failure at the moment a grant or RFP (request for proposals) response is submitted and another after the award.

**Submitting without explicit approval**

*What it looks like:* The package is complete, the deadline is close, and it gets uploaded for that reason.

*Why the file counts it as a failure:* A submission is a binding commitment and carries certifications. Delivery, pricing and reporting all become obligations, and nothing can be edited once the portal has closed.

**Dropping the post-award obligations**

*What it looks like:* The award is announced, the organization celebrates, and the file is closed.

*Why the file counts it as a failure:* A missed grant report can cost the next award, and sometimes it claws back the current one. The file rates this failure as more common than losing the bid, and explains that it happens because the work feels finished at submission.

*What the skill has Claude do instead:* On award, each reporting date, drawdown deadline (the cutoff for drawing award funds) and renewal date goes on the calendar with lead time. Claude is also told to state the ongoing burden plainly, since quarterly narrative and financial reports are, for a small nonprofit, real work that needs staff.

**How they connect**

Reporting appears in both. It is one of the three things a submission obligates, alongside delivery and pricing, and it is the duty whose neglect can cost an organization its next award.